Claude Dashboards, a beta Anthropic announced on October 8, 2026, draws its data by connecting to a data platform. The examples Anthropic named are Amazon Redshift, BigQuery, ClickHouse, Databricks, and Snowflake. Beyond those platforms, the feature also works with the other connectors a user has in Claude, with Salesforce given as one such connector.